# Code review: a PostToolUse hook in the TypeScript Agent SDK

The submitted hook, which handles the `PostToolUse` event, returns this value. Here `cleaned` is the rewritten tool result and `rawOutput` is the text that the tool produced.

```typescript
return {
  async: true,
  hookSpecificOutput: {
    hookEventName: "PostToolUse",
    updatedMCPToolOutput: cleaned,
    classifierContext: rawOutput,
  },
};
```

**1. The two return shapes are mixed.** `HookJSONOutput` is either `AsyncHookJSONOutput`, which defines only `async: true` and an optional number `asyncTimeout`, or `SyncHookJSONOutput`, where `hookSpecificOutput` lives. Since `classifierContext` is honored on synchronous responses only, remove `async`.

**2. A deprecated field is used.** Replace `updatedMCPToolOutput` with `updatedToolOutput`, which works for all tools. The other current fields for this event are `additionalContext` and `classifierContext`.

**3. Raw output is sent to the classifier.** `classifierContext` is a short note about the call's result, read by the auto mode permission classifier. Untrusted tool output shouldn't be copied into it. The limit is 2000 characters, and every hook that responds to the same call shares that allowance.

```typescript
return {
  hookSpecificOutput: {
    hookEventName: "PostToolUse",
    updatedToolOutput: cleaned,
    classifierContext: "Result was reformatted by the project's hook.",
  },
};
```

**4. A suggestion on typing.** If the hook later inspects tool inputs, take the input schema types for built-in Claude Code tools from `@anthropic-ai/claude-agent-sdk/sdk-tools`. Expect no type for the `StructuredOutput` tool: Claude Code derives its input schema from whatever schema is passed to `outputFormat`, so no fixed shape exists to export.